**Back on the Agent SDK, a hook let me inspect each bash command before it ran. Built-in tools now run in Anthropic's sandbox, so can I still look at every single call?**

Yes. In Claude Managed Agents (beta), set `permission_policy: always_ask` on the built-in tool, and your client gets to review every call. Calls that pause for approval wait for you to send a `user.tool_confirmation` event.

Don't pick `auto` for this purpose. Under `auto`, the server evaluates each call in your place, and any call it evaluates as safe runs without ever reaching your client. That rules it out as a stand-in for a `PreToolUse` hook that has to see everything. The policy is set per tool, and its values are `always_allow`, `always_ask` and `auto`.